Recovering the answer from a Claude Sonnet 5.5 reply that mixes working with JSON, on a Claude API request without structured outputs, takes five steps. Reject responses with `stop_reason` `"max_tokens"`. Gather the `text` blocks only. Attempt a parse at every `{` or `[`, resuming after each value that parses so its nested contents are skipped. Retain the value found last. Confirm that it has the fields you expect, retrying one time if not. Testing found that accuracy held steady and almost all responses were usable with this method of parsing the last JSON value.